Why does a long screenplay-editing chat lose its cache hits whenever the writer unlocks a new export format? The app, running `claude-opus-5-6` on the Messages API, rewrites its `tools` array each time. Because `tools` comes first in the cached prefix, any edit there invalidates the prompt cache for the whole conversation.

The fix is to define the new tool by value in a mid-conversation system message, a beta enabled by the `inline-tools-2026-09-15` header on the Claude API, Claude Platform on AWS, Claude Models on Google Cloud (Anthropic managed) and Microsoft Foundry. The app appends a `role: "system"` message whose `tool_addition` block contains the full definition. Neither `tools` nor any earlier message is touched, so the cache still hits and the appended message is the only new input processed. One case is different: when `tools` contains no non-deferred tool, the first tool defined by value causes one full cache miss.